This `hooks/hooks.json` file belongs to a Claude Code plugin and runs a formatting script bundled with that plugin:

```json
{
  "description": "Automatic code formatting",
  "hooks": {
    "PostToolUse": [
      {
        "matcher": "Write|Edit",
        "hooks": [
          {
            "type": "command",
            "command": "${CLAUDE_PLUGIN_ROOT}/scripts/format.sh",
            "args": [],
            "timeout": 30
          }
        ]
      }
    ]
  }
}
```

The `PostToolUse` event with the `Write|Edit` matcher triggers the command after Write or Edit tool calls. `${CLAUDE_PLUGIN_ROOT}` resolves to the plugin's installation directory, `timeout` is set to 30, and the top-level `description` is optional.